**Prompt review: asking Claude Cowork for call themes**

A sales lead pointed Claude Cowork at a folder of customer call transcripts and drafted this request:

```
Find the themes in these calls.
```

The draft leaves three things unsaid: what evidence each theme needs, who will read the result, and how long it should be. The suggested prompt for the task supplies all three:

```
Read every transcript in this folder and cluster what customers are saying into themes. For each theme give me the count, the best one-line quote, and which accounts said it. Write the one-page themes brief to the folder for product and marketing.
```

**Evidence.** "The count, the best one-line quote, and which accounts said it" makes each theme something product and marketing can size. The quote lets them hear the point as the customer phrased it.

**Audience.** "For product and marketing" tells Cowork that the deliverable is a brief. Cowork opens with the items those teams act on and does not hand over a spreadsheet or an unfiltered list of clusters.

**Length.** "One-page" obliges Cowork to rank by how often a theme comes up, so remarks made only once do not crowd out the three themes that matter.

Two optional additions improve the draft further. If the team has a brief it likes, placing that example in the working folder gives Cowork a structure and voice to match. Appending one more instruction directs the reviewer's attention:

```
flag anything you're not confident about
```

The flagged items are where to look first when reviewing the brief.